**Worked example: from a question to a sent reply with Claude's Gmail connector**

Priya connected her Google account to Claude earlier. A Gmail connection is made once, so today she only has to turn it on for a new conversation. She selects **+** at the lower left of the message box, finds **Gmail** in the menu (it is under **Connectors** or **Plugins**), and turns it on.

Her first request is a question: "What did Sarah say about the project deadline?" Claude searches her email and answers from what it finds. She follows up in the same conversation, asking Claude to find related threads and summarize the longer exchange.

One of the messages has a 4 MB PDF attached, and Priya asks for a summary of it. Claude can read the file because three conditions hold. Code execution and file creation is turned on in her chat, the file is within the limit of 12 MB per attachment, and her organization's settings don't prevent it.

Next she asks Claude to reply to Sarah. The connector does more than read: Claude can draft, send, reply to, forward, and label email, move it to Trash, or mark it as spam. Priya knows that in some settings, such as the **Auto** permission mode, Claude can send and change email without asking first, so she had set **Permission mode** in her message box to **Manual**.

Claude asks for approval before sending. She reads the request and selects **Allow once**, which approves that single reply. When she later asks Claude to forward the thread to a colleague, Claude asks again.